Lena runs a landscaping company, and on Monday morning she asks Claude to get her crew's pay ready. She expects it to start adding up hours. Claude first asks her four questions.

This follows the timesheet intake reference of the payroll-prep skill in Anthropic's Small Business plugin, published in the GitHub repository anthropics/knowledge-work-plugins. The skill tells Claude to confirm all four items before pulling any data:

- the period start and end, as inclusive dates
- the pay date, meaning when money actually lands
- the pay frequency: weekly, biweekly, semimonthly or monthly
- who is in this run: hourly crew, salaried staff or both

Lena gives the dates, says pay is weekly, and limits this run to her hourly crew. Claude pulls the roster and hours only after all four answers are in.